The `Unknown command` reply in Claude Code is limited to interactive terminal sessions. From v2.1.274, every other session sends a prompt with an unmatched `/` name to Claude as a normal message, along with a note that the command didn't run. That includes `-p` runs, Agent SDK applications, the Code tab of the Desktop app, the VS Code extension's chat panel, cloud sessions, and cloud scheduled tasks. Built-in commands are the exception: when one can't run in such a session, Claude Code answers that the command isn't available and doesn't pass it to Claude.